Anthropic Interviewer is a research survey tool from Anthropic that runs on three Claude plans: Free, Pro and Max. A person on any of those plans is within its scope. The tool is not currently available for Anthropic's commercial products, a group that includes Claude for Work and the Anthropic API. A developer who builds on the Anthropic API, or an organization that uses Claude for Work, will therefore not find Anthropic Interviewer offered in those products at present.